**Q: We allow only specific agents on our Claude Tag gateway. How do I find the subject that a channel uses now?**

Start with the channel's **Advanced** tab and copy the subject from there. If the tab shows no subject, or your rule already lists the one it shows, log the verified subject of each request you reject. Keep in mind that a logged subject can belong to an agent that several channels share. Before a subject goes into your federated agent access rule, confirm that it starts with your **Subject prefix**, `wimse://identity.anthropic.com/org/<your organization ID>/agent/`, and leave it out if it doesn't.